**Q: Plan's approved for our measured Claude API latency search. What's stage two?**

Three jobs, all ahead of any comparison between candidates. First, run the baseline, which is your current setup. Second, write down five decision rules: the wait and percentile being measured, what clears the quality bar, the cost limit per task, what counts as a difference in seconds, and how a tie is settled. Having them on paper early means no rule gets chosen after its result has been seen. Third, price the plan with the final re-run held back. That re-run is the fresh pass at the end of the search that repeats both chosen results and produces the numbers you report.